Cost basis and lot-level fields are not confirmed to be available on all Addepar deployments. To keep invented lot data out of a portfolio review, Claude is instructed to check the live tool schema first and to pass a tax-lot value in `groupings` only if one is documented there. Where the schema offers none, or cost basis is absent from the columns that come back, it must state the gap outright. The portfolio-rebalance-review skill, published by Anthropic in the Claude for Financial Advisors plugin, sets this condition for Addepar tax-lot detail.